An identity engineer at a travel company searches a role's permissions for an OAuth scope he knows by heart, one containing a colon and slashes, and the search finds nothing. The reason lies in how the `anthropic_rbac_role_permissions` data source of the public-beta Anthropic Terraform provider reports scopes. The `scope` field under the `connector_scope` resource names an OAuth scope that the role may receive when tokens are minted for the connector.

That field is subject to the same encoding rule as `tool_name` on `connector_tool` rows. A scope containing characters outside `[a-zA-Z0-9_-]`, or colliding with a reserved form, appears server-encoded in a stable `{prefix}_{32-hex}` form. OAuth scopes routinely contain `:` and `/`, so most of them appear encoded. He should look for the encoded value on rows with the relevant `connector_id` instead of the literal scope string.